A sales manager or product manager at Anthropic who doesn't know SQL, and can't say which table holds a given number, can still query the company's data warehouse through Claude Cowork. The schema, the naming conventions and the tables' quirks are captured in a skill that any Anthropic employee can install. This is the company-wide data skill, shipped by the finance and strategy team, and Anthropic's guide to how its teams use Claude Cowork describes it as that team's "true unlock."